**Clearing away test environments after each run**

Ingrid opens the **Cloud environments** admin page on claude.ai and sees leftovers from her team's pipeline, which makes a new test environment on every run and never removes it. She has been deleting them by hand.

The job can clean up after itself. A DELETE request removes a Claude Code self-hosted environment (public beta on Team and Enterprise plans), so each CI run starts clean. Ingrid adds it as the final step:

```bash
curl -fsS -X DELETE -H @- \
  -H "anthropic-beta: ccr-byoc-2025-07-29" -H "anthropic-version: 2023-06-01" \
  "https://api.anthropic.com/v1/code/runners/self-hosted/pools/$ENVIRONMENT_ID" \
  <<<"Authorization: Bearer $ADMIN_TOKEN"
```

`$ENVIRONMENT_ID` is the ID returned when the environment was created. `$ADMIN_TOKEN` is the claude.ai OAuth access token of an account with an Owner role, read fresh each run and passed via stdin with `-H @-`, which needs curl 7.55 or later.